An analyst at a research lab needs a calculation inside her SQL queries that her database does not offer, and a colleague suggests writing it as a new function. The `vsql-extension-builder` skill, part of the VillageSQL Skills plugin on the Claude marketplace, targets this kind of work on VillageSQL, which is MySQL with extensions. The extensions it builds are custom SQL functions or custom types. According to the plugin's listing, it produces production-quality extensions end-to-end by following a structured workflow of 7 phases. The workflow is persona-driven, meaning that defined roles own the different phases. She would start by invoking `/vsql-extension-builder` followed by a description of the function she needs.